A university's IT lead ran a pilot in which the library staff had a special install rule for a citation add-on. The pilot has ended, and she asks what those staff members will be governed by once their exception is deleted.

In the Claude Plugins API, which is available to Claude Enterprise organizations only, the Remove Plugin Installation Setting endpoint can delete one RBAC Group's own setting for an organization-owned Plugin. She puts the group's ID, prefixed `rbac_group_`, in the `target` position of `DELETE /v1/organizations/plugins/{plugin_id}/installation_settings/{target}`.

Once the group's setting is gone, its members fall back to the Plugin's organization-wide setting or to the settings of their other groups. A librarian who also belongs to another group with a setting for that Plugin may therefore end up under that group's setting. If the library group holds no setting of its own, the request returns 404.